# Worked example: "What repositories do I have?"

This trace follows one question through an application that uses Claude with MCP (the Model Context Protocol). The participants are the user, your server, the MCP client (the component that talks to MCP servers), an MCP server that provides GitHub tools, GitHub and Claude.

1. **The question arrives.** The user submits "What repositories do I have?" to your server.
2. **Tools are gathered.** Claude must be told which tools exist, so your server asks the MCP client for a tool list before it contacts Claude. The client sends a `ListToolsRequest`, and the MCP server answers with a `ListToolsResult`.
3. **The first Claude request goes out.** It carries the user's question plus the available tools.
4. **Claude asks for a tool.** Having analyzed the tools, Claude decides that it needs one and responds with a tool use request that specifies the arguments.
5. **The tool is invoked.** Your server recognizes the tool use request and asks the MCP client to execute that tool with Claude's arguments. The client sends a `CallToolRequest` to the MCP server.
6. **GitHub is called.** The MCP server makes the actual API call to fetch the user's repositories.
7. **Data returns.** GitHub sends back the repository data. The MCP server wraps it in a `CallToolResult`, which passes through the MCP client to your server.
8. **The second Claude request goes out.** Your server sends the tool results as part of a user message, and Claude now has what it needs to write a complete response about the repositories.

This single question involved two requests to Claude and two exchanges with the MCP server.